**Rerunning our unchanged setup in every pass feels wasteful. We're comparing a dozen latency changes on the Claude API and cash is short. Surely that's the first thing to go?**

It stays. In a measured latency search, where many changes are weighed on an eval, the current setup is the baseline, and it runs side by side with the candidates in every pass regardless of budget.

Two other moves fit a small budget. Begin with whatever makes later runs cheaper, which means caching where input tokens dominate the cost of a run. Then shrink the slice of eval tasks that each pass covers. A pass over fewer tasks with the baseline included is acceptable, while a pass without the baseline is not.